A release-management agent on the Claude API has to find out whether a build passed, which means reading huge test logs. Those logs then sit in the main conversation for the rest of the release, although only the verdict matters.

A subagent fits this step. It is a nested loop that absorbs its own heavy tool results and hands back one line, such as "two tests failed in the payments module." It can optionally run on a cheaper model.

Two limits apply. The subagent starts a fresh prefix and shares no prompt cache with the parent, so the parent's cached context gives it no discount. It also suits only self-contained steps: if the deciding model needs the intermediate context to judge well, for instance reading stack traces to decide whether a failure blocks the release, the step should stay in the main loop.